Claude Security drew customer comments that Anthropic quoted in its public beta announcement. One said the product "helps us accelerate how we generate and secure new code at the scale and speed of DoorDash," adding that it surfaces deep vulnerabilities accurately and pipes findings into workflows so engineers can act on them in context. A different customer reported using patches built with Claude Security to close real vulnerabilities in minutes, not days.